The τ-bench setup guide in anthropics/cwc-workshops separates Python tools into two groups. `uv`, `poetry`, `hatch` and `conda` manage their own environment, while `pip` and `conda install` mutate whatever environment is active. The guide says the two kinds are not interchangeable: mixing them silently installs into the wrong place, and the failure surfaces later as an import error, not at install time. Its general principle is to install, execute and verify through the same path, since a package that imports fine in one environment proves nothing about another.